**Claude Opus 5.5 and Claude Sonnet 5.5: computer use by platform**

Claude Opus 5.5 and Claude Sonnet 5.5 accept different computer use tools depending on where they run. On the Claude API and Google Cloud, `computer_toolset_20260801` is the only one either model takes. On Amazon Bedrock, both still accept the older `computer_20251124`. Claude Sonnet 5.5 has one further rule that ignores platform: it rejects `computer_20250124` everywhere.